With `auto` chosen as the tool permission policy for a Claude Managed Agents (beta) agent, a tool call can pause and ask for approval. The reply comes from the application's own loop that streams the session's events. Two rules govern that reply. If nobody is watching the run, the loop answers `deny`. It also never answers `allow` to every paused call as a blanket response. Java applications need SDK 2.63.0 or later to use this policy.